**"No module named 'claude_agent_sdk'"**

"No module named 'claude_agent_sdk'" is the Python error in Anthropic's Agent SDK workshop (anthropics/agent-sdk-workshop) that signals one of two things: the requirements were never installed, or they were installed into a different Python environment from the one running the agent. Compare the locations of `python` and `pip`, then reinstall.

```bash
which python
which pip
pip install -r requirements.txt
```

Users of `pyenv`, `conda` or a virtualenv should also confirm that they are inside the right environment.